Prometheus loses access to metrics port 9464, and your own restriction on API port 8400 stops applying, once the egress gateway (`cma-egress`) is enabled for self-hosted Claude Managed Agents on Kubernetes. Both effects come from a network policy that the server chart's upgrade places over the server pods. That policy admits all sources on 8400, and a connection succeeds whenever any single policy allows it. To keep scraping, put the namespace where Prometheus runs in `cma-server-values.yaml` under `server.telemetry.prometheus.scraper.namespace`.